**Decision guide: which TypeScript Agent SDK message answers your question?**

An application iterating over `query()` from `@anthropic-ai/claude-agent-sdk` receives many message types. Four of them cover common status questions, and all four carry `uuid` and `session_id`.

| Question | Message type | Match on |
|---|---|---|
| Is authentication under way? | `SDKAuthStatusMessage` | `type: "auth_status"` |
| Is a tool still executing? | `SDKToolProgressMessage` | `type: "tool_progress"` |
| How did a hook end? | `SDKHookResponseMessage` | `type: "system"`, `subtype: "hook_response"` |
| Did a task begin? | `SDKTaskStartedMessage` | `type: "system"`, `subtype: "task_started"` |

For authentication, read the boolean `isAuthenticating`, the string array `output` and the optional `error`. This message appears during authentication flows.

For a running tool, `tool_progress` repeats periodically. It identifies the call with `tool_use_id` and `tool_name`, gives `elapsed_time_seconds`, and includes `parent_tool_use_id`, which may be `null`. It may add `task_id`, `heartbeat`, `subagent_type` or `subagent_retry`.

For a completed hook, check `outcome`, which is `"success"`, `"error"` or `"cancelled"`. `hook_id`, `hook_name` and `hook_event` identify the hook, the text is in `output`, `stdout` and `stderr`, and `exit_code` is optional.

For a new task, `task_id` and `description` are always present. The optional `task_type` names the kind of work, with values such as `"local_bash"` for Bash commands and Monitor watches, `"local_agent"` for subagents, `"mcp_task"` for MCP tool calls running in the background, or `"remote_agent"`. The other optional fields are `run_id`, `tool_use_id`, `subagent_type`, `is_backgrounded`, `spawn_depth`, `parent_task_id`, `workflow_name`, `prompt` and `ambient`.

Authentication and tool progress are recognized by `type` alone. Hook responses and task starts share `type: "system"`, so a handler must also test `subtype`.